**Q: New to this, sorry. My books are in MYOB, so will the cash-flow-snapshot skill grab my starting bank balance from there?**

It won't. In the cash-flow-snapshot skill from Anthropic's small-business plugin, MYOB supplies accounts receivable and accounts payable data, meaning what customers owe and what the business owes vendors. The skill describes MYOB as read-only and says it holds "no bank or cash balances at all", so Claude must never source an opening balance from it. The starting figure has to come from elsewhere, for example by Claude asking, "What's in the business account right now, and as of what date?"